**I'm writing my first Agent Skill for Claude. What's the minimum file I need?**

You need one file named `SKILL.md`. An Agent Skill is a package of instructions and optional resources that Claude uses when relevant, and every Skill must have this file. It opens with YAML frontmatter between two `---` lines, holding the two required fields, `name` and `description`. Markdown comes after that, usually a title, step-by-step instructions, and concrete examples:

```markdown
---
name: your-skill-name
description: Brief description of what this Skill does and when to use it
---

# Your Skill Name

## Instructions
[Clear, step-by-step guidance for Claude to follow]

## Examples
[Concrete examples of using this Skill]
```

Replace the bracketed lines with your own guidance and usage examples.